Code that parses Microsoft Purview classifications out of Compliance API responses needs two things: the outcome of the label read and the labels themselves. The outcome is the `type` string, and the labels are entries in a `labels` array. A successful read with one label looks like this:

```json
{"purview_sensitivity_labels": {"type": "found", "labels": [{"label_id": "1e5447a7-0548-4856-b1af-4c253c3ad016", "entra_tenant_id": "f44a5b26-9898-45b5-9cf1-e62a1a758d3c", "set_at": "2026-09-30T14:02:11Z", "has_protection": false}]}}
```

Both sit inside one object named `purview_sensitivity_labels`, which is part of a beta for Claude Enterprise organizations.